# Reviewer's Checklist for an initiating-coverage Revenue Build

Anthropic's financial-services repository says that its agents draft analyst work product for review by a qualified professional. The questions below compare a finished Excel model with the instructions in Task 2 (Financial Modeling) of the initiating-coverage skill, which is in the repository's equity-research plugin.

**Product table**
- Does each category show its sub-products, a category total, its percent of total revenue and its year-over-year (YoY) growth?
- Do services revenue and other revenue have separate rows, placed above total revenue and total revenue growth percent?
- Is absolute revenue stated in $M for each category?
- Are the sub-categories granular? The skill rules out a table with just 3-5 top-level categories.
- Can a reader see the mix shift over time?
- Is every projection linked to the Assumptions tab?

**Geography table**
- Are all four regions present: North America, Europe, Asia-Pacific and Rest of World?
- Does North America list the United States, Canada and Mexico, and does Europe list the UK, Germany, France and Other Europe?
- Does each region carry a total, a percent of total and a YoY growth percent?

**Reconciliation**
The skill tells Claude to run three checks, and a reviewer can repeat them.
- Does the product total equal the geography total, and do both equal total revenue?
- Do all percentages sum to 100%?
- Are growth rates calculated correctly?

**Link to cost of revenue (Step 3)**
- Is cost of goods sold (COGS) calculated as a percent of revenue?
- Is gross margin modeled for each year?
- Does cost of revenue link to the Assumptions tab?